For a wedding quote, a catering planner's assistant receives a single reply in which Claude requests prices for the starters, the mains and the dessert table. The Go code currently appends a separate message to the history after each price lookup.

A manual tool loop in the Claude Go SDK returns the results together instead: one user message, one turn. Collect a result block per call, then spread the slice into `anthropic.NewUserMessage`, which is variadic and so accepts any number of blocks:

```go
toolResults := []anthropic.ContentBlockParamUnion{}
// append one anthropic.NewToolResultBlock(block.ID, result, false) per call

messages = append(messages, anthropic.NewUserMessage(toolResults...))
```

The append comes after the loop over `resp.Content` has finished. If the slice is empty, which rarely happens on a `tool_use` stop, break out first so that no empty user message is sent.